A TypeScript developer is building an agent on `claude-opus-5-5` that fills in conference registration forms. Out of habit she wrote each browser action in her class as an arrow-function field, and she named the text-entry action `type`. The SDK isn't picking up her code for those actions.

Her class is a driver for the browser toolset in Anthropic's TypeScript SDK (beta), a subclass of `BetaAbstractBrowserToolset20260801` whose members are the actions Claude can call. Two TypeScript rules apply to it.

First, members must be written as methods, not arrow-function fields. The SDK finds members on the prototype, so a member such as `navigate` has to be declared with method syntax in the class body.

Second, the `type` member is spelled `type_` in TypeScript. She renames her text-entry action from `type` to `type_` and rewrites every member as a method.